# Decision guide: which sessions need `parentSettingsBehavior: "merge"`?

Use this guide for machines that have client-side managed settings and connect to a Claude apps gateway. The opt-in concerns parent settings, which an app such as Claude Desktop passes to Claude Code at startup.

**First, does a `policyHelper` supply your managed settings?** If so, the opt-in is unavailable, because Claude Code doesn't merge parent settings on those fleets.

**Otherwise, decide by session type.**

| Session | What to do |
|---|---|
| Cowork session | Set the opt-in |
| Claude Desktop Code tab session under a gateway `cli` policy | Set the opt-in |
| That Code tab session running over SSH | Set the opt-in on the remote host |
| Session signed in through `/login` | Nothing, since it fetches its policy from the gateway without the opt-in |

**What goes wrong if parent settings are ignored?** A Code tab session under a `cli` policy loses the egress allowlist. Plugins already installed from user-added marketplaces can also keep loading after you turn those marketplaces off in Claude Desktop's managed configuration.

**Will the whole gateway policy reach Cowork?** No. In a policy's `cli` or `code` block, keys beyond the model allowlist, disabled tools, and egress allowlist go to `/login` clients. Hooks, `env`, and scoped permission rules such as `Bash(npm *)` fall in this group. To have them apply in the Code tab, put them under `code`, where they arrive when the conditions for the Code tab hold. They don't reach Cowork or Chat sessions.